An in-house lawyer named Samira has a vendor's master services agreement on her desk. She wants one step that carries the whole review from start to finish, without assembling pieces herself.

Claude for Legal, Anthropic's repository of legal plugins, offers named agents for this. They are end-to-end workflow agents with job-style names, and the README says a single command runs each one. Its examples include Vendor Agreement Reviewer, DSAR Responder, Termination Reviewer and Claim Chart Builder. Samira's match is Vendor Agreement Reviewer, in the `commercial-legal` plugin, which reviews a vendor MSA against the user's playbook and produces a redline memo. She runs:

```
/commercial-legal:review
```

The README states that every output is a draft for attorney review, so Samira still reviews and verifies the memo before it is sent or relied on.